A 400 error can appear when C# code written around a fixed number of thinking tokens is pointed at Claude Fable / Mythos 5/5.1/5.2, Opus 4.7+ or Sonnet 5+. Those models have dropped the fixed budget altogether, while Opus 4.6 and Sonnet 4.6 treat it as deprecated. Adaptive thinking is the replacement. In the Anthropic C# SDK, the construct to look for and remove is `ThinkingConfigEnabled`, shown with `N` standing for the token count:

```csharp
new ThinkingConfigEnabled { BudgetTokens = N }
```